A program coordinator asks for the migration plan again on Monday, unsure whether last week's version still reflects the analysis. The modernize-brief command of the code-modernization plugin settles this by comparing ages of files.

If an input, such as `ASSESSMENT.md` or `topology.json`, is newer than the existing `MODERNIZATION_BRIEF.md`, regenerating the brief is justified. If the brief is newer than every input and the coordinator re-ran the command anyway, Claude is told to ask what changed.

The coordinator can also check this herself. The command has Claude note the input timestamps in the header of the Modernization Brief, so the document shows which versions of the analysis files it was built from.